The Sentry plugin, available from Anthropic's plugin marketplace, is the companion to the Claude Tag Sentry connector. Its job is to let Claude know how to call Sentry's API. The connector holds the credential and calls Sentry's HTTP API, and the plugin should be paired with it when you set up Claude Tag to pull errors and stack traces into threads.